**I ran the self-hosted Claude Managed Agents quickstart, then signed in to the console as a developer, and the agent isn't listed. Was it deleted?**

Its absence from your list is explained by visibility rules. The quickstart's agent and session are created with the server API key, and an agent or session created with that key appears in the console only to administrators.

With the `developer` or `user` role on a self-hosted Claude Managed Agents server, you see only the agents and sessions that you created under your own sign-in. An administrator can see the quickstart's agent. To have one in your own list, create it while signed in as yourself.